Setup of customer-managed encryption keys (CMEK) with Azure Key Vault can't start until a Claude organization meets three conditions. CMEK has to be turned on for the organization, the Compliance API has to be on, and Anthropic has to have approved the organization for Access Transparency. Claude Platform adds a fourth condition, a workspace that retains data. A new workspace is the ideal choice, because whatever a workspace already contains stays under Anthropic's key.